**My MCP template matches source code, PNGs and Markdown. I was going to set `mimeType` to whichever type is most common. Fine?**

Leave it out in that case. In the Model Context Protocol (MCP) schema version 2026-07-28, the `mimeType` field of a `ResourceTemplate` states the MIME type for all resources that match the template, not for a typical one. It should only be included when every matching resource has the same type. Since the field is optional, a mixed template is valid without it:

```json
{
  "uriTemplate": "file:///{path}",
  "name": "Project Files"
}
```

Add `mimeType` to a template only when you can say the same type applies to everything its `uriTemplate` matches.